So that its reading and writing follow a person's real Roam habits rather than a generic format, Claude picks up the guidelines of a Roam graph as soon as work in that graph begins. Those guidelines cover naming conventions, page structure and preferences that the user has recorded. This behavior is described in the claude.com marketplace listing for the Roam Research connector.